**New to MCP Inspector. I want to call my server from a shell script rather than clicking around. Which mode and which flags say what to call?**

Use the CLI client, selected with `--cli`. The MCP Inspector's whole scripting surface belongs to it, and the web and TUI clients don't define these flags. The CLI-only flags that choose what to invoke are `--method`, `--tool-name`, `--tool-arg`, `--tool-args-json`, `--uri`, `--cursor`, `--prompt-name`, `--prompt-args`, `--event-name`, `--event-arg`, `--log-level`, `--metadata`, `--tool-metadata` and `--rename`.

```bash
mcp-inspector --cli node build/index.js --method tools/list
```

Keep `--cli` first, because launcher parsing stops at the first argument the launcher doesn't own, and the default client is web. If your server takes flags of its own, place a bare `--` after them and put the Inspector's options after that separator.